A sales representative who covers several Indian cities by rail already uses Claude for planning her week and wants her train questions answered in the same conversation. RailCore, a connector listed in the Claude marketplace on claude.com, is built for that. It answers Indian Railways questions inside Claude, drawing on live data and timetable data.

Its coverage includes train running status, station boards, trains between stations, seats, fares, coach position and PNR status. It also keeps saved trips and sends alerts. She adds it from the listing's "Add to Claude" link and signs in with a RailCore account. RailCore is independent and has no affiliation with IRCTC or Indian Railways, and it does not book tickets, so any ticket she decides on is booked on IRCTC.